Competitive Displacement is the third bucket of Strategic Fit Analysis in the Corporate Development tear sheet, the acquisition-target profile described by S&P Global's tear-sheet skill in the anthropics/financial-services repository. It asks whether the target is a competitor, or whether acquiring it removes a competitor from the market. The bucket names the target's key competitors and explains how the competitive landscape would change once the acquisition is complete.